`data_retention_periods` is the update that appears inside a `claude_organization_settings_updated` activity when an admin edits the organization's retention policy. It is one example of how the Claude Compliance API Activity Feed treats settings: an activity is written when someone saves a change. Defaults are handled differently. If Anthropic changes a setting's default, the feed records nothing. To read what a setting is right now, call the Get effective organization settings endpoint.